`/ip-legal:cease-desist` is the skill in Anthropic's claude-for-legal IP Counsel Plugin that handles cease-and-desist (C&D) letters. It will not send anything itself. Instead it drafts the letter, surfaces the relevant entry in the user's approval matrix, which the cold-start interview asks about during setup, and then waits for the approver. The plugin's README explains the restraint in one line: "Sending a C&D starts a fight."